Drew Garner, Smartsheet's SVP of AI & Data Platform, argued that most companies misjudge AI adoption: "they think it's a tools problem. It's not. It's a knowledge problem." He said teams must change their culture to accept letting the tool write code, then go further by teaching it their team's patterns so it improves at the team and org level. Before adopting Claude Code, Smartsheet's engineers had AI coding tools that stopped at line-level completion, and data sat fragmented across Snowflake, service databases and internal APIs.